**Reviewing the queue of member requests for more usage credits in Claude Enterprise**

Admins who need to see who has asked for a higher spend limit can pull the list newest first. People who have left the organization don't appear, since their requests are left out. Results arrive in a `data` array, and more pages exist until `next_page` comes back null. The call is `GET /v1/organizations/spend_limit_increase_requests`, made with a key that has `read:spend_limits`. It is part of the public beta Claude Enterprise Admin API, offered to Enterprise organizations that have enabled usage credits.